**We just rolled out Claude Enterprise, and I handle accounts for new hires and departures. Who is this new Admin API user management feature meant for, and could I run it from the tools my team already has?**

It is meant for roles like yours. Anthropic's Claude changelog entry of July 14, 2026 files the feature under the department "IT and admins." According to that entry, IT can now onboard and offboard people from its own systems by calling the Admin API. In practice that covers actions such as sending an invite to someone joining and removing a member who leaves. The capability was announced as a beta, open to all Claude Enterprise organizations.